**Q: My writer agent and reviewer agent keep going back and forth forever. The reviewer always finds one more nitpick and my bill keeps climbing. What did I miss?**

You are probably missing stopping criteria. Anthropic's article "Common workflow patterns for AI agents—and when to use them" (March 5, 2026) advises setting them before an evaluator-optimizer loop starts iterating: define a maximum iteration count and specific quality thresholds. It describes your situation as the risk of leaving them out. The evaluator keeps finding minor issues and the generator keeps tweaking, so the loop grows expensive, yet quality plateaus well before the iteration stops. In the article's words, "Know when good enough is good enough."